Once the `ANTHROPIC_API_KEY` environment variable holds an Anthropic API key, Python code does not need to pass the key to the SDK by hand, since the client reads that variable by default. The Claude Cookbook's retrieval augmented generation (RAG) notebook from July 2, 2024 still spells the key out as `api_key=os.getenv("ANTHROPIC_API_KEY")` and marks it as optional. The shorter form below builds an equivalent `anthropic.Anthropic` client.

```python
import os
import anthropic

os.environ["ANTHROPIC_API_KEY"] = "ANTHROPIC KEY HERE"
client = anthropic.Anthropic()
```